A junior associate at a Seoul firm has to answer a lease dispute by Friday. Her supervising partner wants to know which articles of Korean law apply, whether courts have ruled on similar facts, and how to rebut the landlord's argument, with a reference behind every point.

The SuperLawyer MCP server, offered as a plugin in the Claude marketplace by Law&Company, is described as covering each of those needs. According to its listing, it answers questions on Korean statutes and case law with cited sources. The listing names three kinds of content: the applicable provisions and their interpretation, similar precedents from the Supreme Court and lower courts, and counterarguments to opposing claims.

She can add the plugin to Claude and put her lease question in the conversation, provided she has a SuperLawyer account, which the plugin requires.